Inputs and expected outputs for a Promptfoo evaluation are specified by test cases, which can either be written inside `promptfooconfig.yaml` or imported from another file. The summarization evaluation in Anthropic's claude-cookbooks repository chooses to import them, keeping its test cases in `tests.yaml`. Its prompts are also kept outside the configuration file, in a Python file named `prompts.py`.